**`limit` and `page` on Get Skill Usage**

`limit` and `page` control pagination on the Claude API's Get Skill Usage endpoint, available on Claude Enterprise plans with the `read:analytics` scope. `limit` sets the number of results per page, from 1 to 1000, and defaults to 100. `page` takes an opaque cursor copied from the `next_page` field of a previous response. In this example, `{next_page}` stands for that cursor:

```http
GET /v1/organizations/analytics/skills?date=2026-03-02&limit=500&page={next_page}
```